A data engineer at a university is designing a table for staff records from Claude Academy, Anthropic's course site, and needs to know which columns to create. Her first test came back with nothing in it, which she suspects is an error.

The Admin API's enrollments list, available to Claude Enterprise organizations without HIPAA readiness enabled, returns a `data` array and a `next_page` field. An empty `data` array means that no enrollments count toward the organization.

Each item in `data` is one member's record in one course, with these fields:

- `type`, which is `academy_enrollment`
- `id`, such as `acen_01HXYZABCDEFGH`
- `actor`
- `course_id`, such as `acco_tk9do23ky8ac`
- `course_title`, such as `Claude Code 101`
- `status`
- `created_at`, `updated_at` and `badge_issued_at`

In a sample record, `actor` and `status` are nested objects, each with its own `type`, and `next_page` is `null`.